An accounting chat app lets users ask questions while a slow ledger reconciliation runs. The developer appended each new question to the last entry in `messages`, and that conflicts with the code she started from: Anthropic's reference Python loop for async tools on the Messages API, in which slow calls get a `"running"` result and a later result.

That loop sends a single user message, at the start. Its `add_results` function assumes that the last message holds only tool results, and it rebuilds that message.

To support a continuing chat, she should keep the user's text in its own storage, separate from the results. `add_results` then assembles every `user` message, with the `tool_result` blocks first and the user's text after them. The loop also has to stop waiting when a new message arrives.